A developer building a long-form fiction editor wants repeat requests to reuse earlier parts of the conversation, including Claude's lengthy reasoning about the plot. She marks the reasoning block itself as the point up to which the prompt is cached. The Claude API returns a 400 `invalid_request_error`:

```text
messages.{i}.content.{j}.thinking.cache_control: Extra inputs are not permitted
```

The marker she added is a cache breakpoint, set with `cache_control`. A thinking block, which is where the reasoning lives, can't carry one.

Her goal is still reachable. She takes `cache_control` off the thinking block and puts it on a block that comes later in the conversation. The thinking that precedes the marked block is cached along with it, so the plot reasoning is covered without a breakpoint of its own.